**Worked Example: Picking Up a Task in a Different Agent with Meko**

Suppose a developer has spent an afternoon refactoring a module with Claude and runs out of tokens before the job is finished. The developer uses Meko, a Claude marketplace plugin that keeps context (agent memory, conversations and knowledge base documents) in a cloud platform. The steps below follow what Meko's listing says the product does.

**During the session.** Meko saves the AI conversation. The plugin has six tools named for conversations: `conversation_create`, `conversation_add_message`, `conversation_get`, `conversation_list`, `conversation_update` and `conversation_delete`.

**From conversation to memory.** Meko extracts facts from the saved conversation and places them in searchable memory. As a result, the afternoon's work does not have to be reprocessed later from all the individual pieces of data.

**Switching tools.** The developer opens Cursor. Access to Meko runs through a remote MCP (Model Context Protocol) endpoint, which any MCP-capable agent can use. Cursor is one of the agents Meko names, along with Claude, Codex and other AI chat apps with MCP.

**Resuming.** Meko lets users switch between large language models (LLMs) and integrated development environments (IDEs) and pick up where they left off, so the developer continues the refactoring with the stored context.

Running out of tokens is one of three situations in which Meko says this ability helps. The other two are an LLM going down for a while and a user wanting a different AI provider. Switching is also optional: Meko supports resuming context over time, so the developer could return to the same task later.